**`bundle exec ruby client.rb <server path>`**

`bundle exec ruby client.rb <server path>` starts the Ruby client from the Model Context Protocol (MCP) "Build an MCP client" tutorial against any MCP server. The single argument is the server's script. A Ruby server is given as its `.rb` file, a Python server as its `.py` file, and a Node server as its `build/index.js` file.

```bash
bundle exec ruby client.rb path/to/server.rb # ruby server
bundle exec ruby client.rb path/to/server.py # python server
bundle exec ruby client.rb path/to/build/index.js # node server
```